**Decision guide: where to keep the agent token signing key in self-hosted Claude Managed Agents**

A self-hosted Claude Managed Agents server with agent identity enabled signs its agent tokens with one key. It needs `agent_identity.issuer` and exactly one of the locations below.

| Where the key lives | Setting | Value |
| --- | --- | --- |
| A file | `agent_identity.key_file` (`CMA_AGENT_IDENTITY__KEY_FILE`) | Path of the PEM private key |
| Your secret manager | `agent_identity.key_secret` (`CMA_AGENT_IDENTITY__KEY_SECRET`) | Secret name, minus the prefix |
| AWS KMS | `kms_key.provider: aws_kms` | `kms_key.key` is the key's ARN |
| Google Cloud KMS | `kms_key.provider: gcp_kms` | `kms_key.key` is the resource name of one key version |

**Choose the file** when you can place a PEM private key at a path that the server reads.

**Choose the secret** when the PEM private key is stored in your secret manager. `secret_store.prefix` is the string that starts the name of every secret the server creates, and it is left out of `key_secret`:

```yaml
secret_store:
  type: aws_secrets_manager
  region: us-east-1
  prefix: cma/
agent_identity:
  issuer: https://agents.example.com
  key_secret: signing-key
```

Here the value is written as `signing-key`, with no `cma/` in front.

**Choose a key management service** when the signing key is held in AWS KMS or Google Cloud KMS, the two supported providers. Setting `agent_identity.kms_key.provider` makes `agent_identity.kms_key.key` mandatory. For `gcp_kms`, that value must identify a specific key version.

`agent_identity.published_key_files` is not a fourth option. It adds extra PEM public keys to the published key set for use during rotation, and appearing in it doesn't make a key the signing key. Its contents arrive on your web host only when `export-issuer` has been given the list and you have republished the files that it produces.